**Our admin dashboard uses Sign in with Claude, and only members of our Claude Console organization should get in. What does launch look like, and could a later edit lock them out?**

Launch needs no review. On the app's **Settings** tab, pick your organization under **Who can link** and save. The status changes to **Active**, and nobody outside the organization can sign in. If a later change to the app goes under review, your members can keep signing in while that review runs.

The risky move is widening the audience. Opening the app to other people later can stop members from signing in until Anthropic approves it. Sign in with Claude is in beta, so these behaviors can change.